A restaurant ordering assistant sends Claude three things: house rules that almost never change, a menu updated daily, and the diner's question. The developer wants the rules to stay reusable when the menu changes, and wants to decide himself where reuse stops.

Explicit cache breakpoints in the Messages API fit. This form of prompt caching puts `cache_control` directly on individual content blocks, each marking the end of a cached prefix. It is the choice when sections change at different frequencies or when fine-grained control is needed. Automatic caching, by contrast, uses one top-level field and selects the last cacheable block.

```json
{
  "system": [
    { "type": "text", "text": "House rules...", "cache_control": { "type": "ephemeral" } },
    { "type": "text", "text": "Today's menu...", "cache_control": { "type": "ephemeral" } }
  ]
}
```

These two markers use two of the 4 available breakpoint slots, with the most stable content placed first.